**Q: Can I control how the advisor reasons by changing `thinking`? I assumed one field covered everything in the request.**

It doesn't cover the advisor. When a Claude API request lists the advisor tool in `tools`, the `thinking` field applies only to the executor. Take a request that includes the advisor tool and this setting:

```json
{
  "thinking": {"type": "adaptive", "display": "summarized"}
}
```

Adaptive thinking, in which Claude determines whether and how much to think, is configured here for the executor, and so is the summarized display. Editing the type or the display value changes the executor's configuration and does not configure the advisor.